**An authorization server that can't track `jti`**

Say an authorization server other than Keycloak has no way to confirm that a `jti` is new. One missing check is enough to rule it out, and so is serving several tenants from either the authorization server or the MCP server. The administrator's first move is to have the operator of the self-hosted Claude Managed Agents deployment ask their Anthropic account team. The server must not accept the deployment's signed JWTs, its workload authorization grants.